Defining a prompt once and using it repeatedly, standardizing a common workflow, distributing a prompt to a team or to several projects, and reaching a complex prompt quickly are four goals that a Claude Code user may have. The command-development skill from Anthropic's plugin-dev plugin labels them reusability, consistency, sharing and efficiency. It attributes all four to slash commands, the Markdown files containing prompts that Claude executes when they are invoked.